**`CLAUDE_CODE_INSTALL_SKIP_PATH` (Claude Code environment variable)**

`CLAUDE_CODE_INSTALL_SKIP_PATH`, when set to `1`, stops both the Claude Code installer and the `claude install` command from adding `~/.local/share/claude/bin` to `PATH` in your shell startup files. On Windows, it stops them from adding the directory to your user `PATH`. Set the variable in your shell before you install. It requires Claude Code v2.1.361 or later.

```bash
export CLAUDE_CODE_INSTALL_SKIP_PATH="1"
claude install
```